Sections, grid, spacing, type, colours, corners, shadows and the layout on a phone are the features that carry over from an original design to the user's new site, where the name and wording are the user's own. That description comes from WeInc's marketplace listing for its Claude plugin, Copy Any Design.